**Team plan. Claude Code says `Ask your admin to turn on /big-bets`. What do I tell them to click?**

Ask someone with the Owner role to turn on the **Big bets** toggle at **Organization settings > Claude Code**, which is at https://claude.ai/admin-settings/claude-code. On a Team plan, that message means an Owner needs to enable the toggle for `/big-bets`, the command that has Claude research your repository or idea in a cloud session and rank the large jobs that could make or save the most money. The command is in public beta on some plans, and it's unavailable in organizations with the HIPAA configuration.